**I'm pitching tool search to my manager as a way to stop the agent picking the wrong tool. Fair argument?**

Pitch it on cost instead. Tool search lets the Claude API load a deferred tool's definition only when needed, and Anthropic compared that with loading every definition up front. The test used an issue-triage agent on an earlier Claude model, with catalogs of up to 502 tools. Accuracy landed in the same range both ways, and the model never called a wrong tool. At that scale, unused definitions cost money, not correctness.

The cost case is solid: the run stayed at $0.56 with the extras marked `defer_loading`, while loading all 502 definitions cost $1.02. These results cover that earlier model and catalogs up to that size.